Getting a recording's video, console, network and logs into a development tool in one package takes a single step, according to one Claude Marketplace listing: drop in a link. Four destinations are named for that link, namely Claude, VS Code, Cursor and Windsurf. The link is a Jam link and the component that delivers the entire recording pre-packaged is Jam's MCP, which the Jam listing calls "the fast lane between Jam recordings and your dev tools."